**From a research request back to the setup it needs**

Before you can ask "Research quantum computing developments in 2025", the Python agent has to be running, it needs an API key, and its dependencies have to be installed. Dependencies come from `uv sync`. The key goes into the environment under the name `ANTHROPIC_API_KEY`. The script to launch is `research_agent/agent.py`, run through `uv run python`.

```bash
uv sync
export ANTHROPIC_API_KEY="your-api-key"
uv run python research_agent/agent.py
```

These steps are the quick start of the Multi-Agent Research System, the Claude Agent SDK demo called `research-agent` in the `anthropics/claude-agent-sdk-demos` repository.